Maintaining a running history for every test required one writer to apply all incoming results, so everything lived in one process and could not be horizontally sharded across workers. That was the limitation of the original, v0 architecture of the test impact analysis service Anthropic built to choose tests for each code change, as Sachin Malhotra recounted in September 2026.